**Q: How do I initialize Harness Loop in my project?**

Run this command inside the project:

```
npx @thinhledev/harness init
```

According to the listing for Harness Loop by Thinh Le, a plugin in the Claude plugin marketplace that gives AI coding agents a five-stage process, the command records the project's facts and guardrails. It also does a second job: it sets the project up for Codex.

Both facts and guardrails appear elsewhere in the loop's design. The architect agent in stage 2 resolves project facts that are still unknown, and the reviewer agent in stage 4 looks for guardrail breaches in the change set.